Sensitivity label blocking (beta for Claude Enterprise plans) controls how the Microsoft 365 connector reads email. Opening an email that has a blocked Microsoft Purview label, or opening one of its attachments, gives Claude a notice instead of the content. When Claude lists or searches a mail folder, or searches a shared mailbox, the results leave out emails with a blocked label and emails whose label can't be determined.